**Google Workspace integration and Google Docs cataloging compared**

Anthropic's April 15, 2025 announcement for the Claude apps described two Google-related features that are easy to confuse.

| | Google Workspace integration | Google Docs cataloging |
|---|---|---|
| Purpose | Deeper insight into a user's work context | Better retrieval quality and accuracy |
| Content | Gmail, Calendar and Google Docs | An organization's documents |
| Plans at announcement | All paid users, in beta | Claude Enterprise |
| Setup | Profile settings; on Team and Enterprise plans, an admin must first enable access domain-wide | An Enterprise plan admin enables it for the entire organization |

The Workspace integration extended something Claude already had. Google Docs was supported before, and the announcement added Gmail and Calendar. Once an account is connected, Claude can securely search emails, review documents and see calendar commitments. The user no longer has to upload files by hand or keep restating details of their work and schedule. Members of a Team or Enterprise plan could connect their own accounts only after the admin's domain-wide step.

Cataloging addresses the problem of finding information inside a large body of documents. When an administrator activates it, Claude relies on a specialized index of the organization's documents, which lets it find what is needed even when that sits deep in a lengthy document or is scattered among several files. Anthropic says the feature uses secure retrieval augmented generation techniques, so a user does not have to name the exact files to search. The company also describes it as having enterprise-grade security that keeps data within the organization's control while Claude maintains the confidentiality of that knowledge.